**Q: Why isn't portfolio analytics fetched in parallel with the other data in `/pre-meeting`?**

A read-only subagent can't do that job. In the `/pre-meeting` skill of Anthropic's Claude for Financial Advisors plugin, the sources that come before analytics, such as estate and tax data, meeting notes, email and the plan snapshot, are dispatched in one message as read-only `source-extract` subagents. Portfolio analytics and risk (BlackRock Advisor Center, for example) has different needs: it depends on the holdings the pull returned, it can ask the advisor questions, and it can save a portfolio. The skill warns that a read-only subagent handed this work returns `PARTIAL` with the analytics silently missing, so Claude is told to run it itself once the parallel pull is back.